Letting Claude read Slack while blocking it from sending messages is Anthropic's example of how an admin can narrow what a connector, a link between Claude and an outside tool, is allowed to do. That limit comes on top of a baseline: Claude stays inside the user's existing permissions no matter how the tool was connected. Deciding who gets which products and connectors, and setting granular spend limits for the organization, are admin controls on Claude Enterprise plans.